The `audience` array of a `claude_artifact_sharing_updated` activity in the Compliance API feed (GET `/v1/compliance/activities`) contains objects of three types. An `organization` entry means the artifact is visible to the owning organization. A `users` entry means it is visible to an explicit allowlist of users. An `anyone_with_link` entry means anyone who has the link can view it, anonymous viewers included, so the artifact is shared to the open internet.

```json
"audience": [{"type": "organization"}]
```